Business Associate Agreement (BAA) coverage of Claude Code on Claude for Enterprise depends on whether the organization has a HIPAA configuration. Without one, Zero Data Retention (ZDR) is required for that coverage. For organizations that have enabled HIPAA, local sessions run in the Claude Code CLI or the Claude Desktop Code tab can come under the BAA with no ZDR at all. The condition is that the unified HIPAA configuration has been applied, or its predecessor, the local mode configuration.